Finding that a classic project is archived is a reason to check further before tagging it through Claude Platform's project tag endpoints (beta). The archive state might be the result of a move to the new projects experience in claude.ai, in which case another project with a separate ID was created at the same step. That move is called an upgrade, and the project it creates is the upgraded project.